**Q: We expect to run a few hundred Claude Managed Agents sessions with the same coding setup. Do the prompt and tool list have to be resent on every one?**

No. Create the agent a single time as a reusable resource, keep the ID that comes back, and reference that ID whenever you start a session. An agent in Claude Managed Agents (beta) is the stored configuration of model, system prompt, tools, MCP servers, and skills, and its ID looks like `agent_01HqR2k7vXbZ9mNpL3wYcT8f`. Agents are also versioned, which together with reuse by ID makes them easier to manage across many sessions. For your case, that means one agent definition and a few hundred sessions that point to it.